A sports-news desk generates match recaps through a tool whose text appears as Claude writes it. The parent company is consolidating on Microsoft Foundry, and the desk's engineer asks whether the live recaps survive the move.

They rely on fine-grained tool streaming, which sends tool input without server-side buffering or JSON validation when a tool sets `eager_input_streaming` to `true` on a streaming request. The feature has stable status on Microsoft Foundry. It is also stable on these platforms:

- Claude API
- Amazon Bedrock
- Amazon Bedrock (bedrock-runtime)
- Claude Platform on AWS
- Claude Models on Google Cloud (Anthropic managed)
- Claude Models on Google Cloud (Google managed)

The feature is eligible for zero data retention (ZDR), although restrictions apply to Covered Models. The recap service should keep guarding against partial or invalid JSON.